The `user_profile_id` filter on a Safety Case poll helps a platform that holds a customer's Enterprise Frontier Safeguards (EFS) bucket and therefore reviews that customer's Safety Cases. Passing the customer's user profile ID as this query parameter narrows the poll to them. Java spells it `userProfileId`, PHP `userProfileID`, and C# and Go `UserProfileID`. The filter can miss a Safety Case. A platform checks for that by listing without the parameter and matching `transcripts[].user_profile_id` against the customer's ID.